**Hi! I'm building a research assistant that searches the web, reads pages and runs some code. Will those tools exist if we buy Claude through Google Cloud Marketplace?**

They will on Claude Models on Google Cloud (Anthropic managed), the Claude API that Anthropic runs and you reach through a Google Cloud project. Its Messages API offers the web search tool and the web fetch tool, both with dynamic filtering, along with web domain restrictions and the code execution tool.

You also get the bash, text editor, computer use, browser use, memory and tool search tools, plus custom tools, including async tools. Three related items are in beta: the advisor tool, the browser and computer use SDK toolsets, and memory tool helpers. Model support is listed under **Availability** on each feature's page.